Enterprise Data Controls doesn't cover Claude requests that a company sends through a software vendor's product. When the company uses Enterprise Frontier Safeguards (EFS, Anthropic's beta program) through a vendor, it holds its own bucket and key, and the vendor helps with setting them up. Reviewing each Safety Case also falls to the company's own team.